"Touch base," "home run" and "fourth-quarter push" fill the weekly tips that a sales-coaching app sends to American reps. Its developer now runs them through Claude Sonnet 5.6 for teams in Jakarta and Riyadh, asking only for a translation, and local managers say the advice doesn't land.

One of the best practices for multilingual work with Claude is to consider cultural context: effective communication often requires cultural and regional awareness beyond pure translation. The developer can supply that in the system prompt:

```text
Adapt this English sales tip into Indonesian for reps in Jakarta.
Replace American sports references with ones that suit local readers.
```

A separate version names Arabic and the Riyadh audience. Anthropic's general prompt engineering guidance applies to these prompts as well and can further improve the quality of multilingual output.